For advertising work that spans paid search, paid social, media buying, budget forecasting, campaign QA, creative testing, conversion measurement, attribution, and cross-channel optimization, the Claude marketplace lists a bundle of 12 agent skills. Automations.app makes the bundle, which focuses on pay-per-click (PPC) and paid media, and publishes it as a plugin named PPC & Paid Media Skills - Automations.app.